Can an account object in Henrik's new data model end up in a state that makes no sense? He is adding it to a gym's membership app and wants an opinion on the design before other code depends on it.

The `type-design-analyzer` agent in the PR Review Toolkit plugin reviews type design quality and invariants, the rules a type's values should always satisfy. It rates four dimensions, each on a 1-10 scale: type encapsulation, invariant expression, type usefulness and invariant enforcement. The plugin recommends it when introducing new types, during PR creation with data models, and when refactoring type designs. Henrik can use one of its trigger phrases:

```
"Review the UserAccount type design"
"Analyze type design in this PR"
"Check if this type has strong invariants"
```